The Checkout.com MCP, listed as the Checkout.com plugin in the Claude marketplace, includes a capability that its listing labels "FIND INFORMATION". Four activities fall under that label: searching through the docs, browsing API schemas, reading integration guides and troubleshooting issues. The listing states that users can do these things directly from their code editor.